# Progress Notes as Small Edits

Long tasks can outlast a context window, and the Claude API prepares Claude for that. When a request includes the memory tool (`memory_20250818`), the API adds system prompt text directing Claude to record status, progress and thoughts in memory as the work advances. The text closes with a warning: "ASSUME INTERRUPTION: Your context window might be reset at any moment, so you risk losing any progress that is not recorded in your memory directory."

A progress file under `/memories` can be updated without being rewritten, through two commands that the application's handler executes. Take this three-line file:

```text
Status: translating
Done: chapter 1
TODO: check glossary
```

`insert` addresses a position. The text goes after the numbered line, so this call puts chapter 2 below chapter 1:

```json
{"command": "insert", "path": "/memories/progress.txt", "insert_line": 2, "insert_text": "Done: chapter 2\n"}
```

Any value from `0` to `3` was valid: `0` writes at the very beginning and `3` appends after the last line. The recommended reply is `The file /memories/progress.txt has been edited.`

`str_replace` addresses content. Its `old_str` must occur in the file word for word, and only once:

```json
{"command": "str_replace", "path": "/memories/progress.txt", "old_str": "Status: translating", "new_str": "Status: reviewing"}
```

Leaving out `new_str` turns the command into a deletion, which suits clearing the finished `TODO` line. On success the handler returns `The memory file has been edited.` and then a snippet of the file with line numbers.

Neither command operates on directories. A directory path should yield a "file does not exist" error.